A nonprofit that wants Claude to find the right tools for later work can teach it the organization's layout one time at the start. Claude learns where everything is kept, stores that knowledge in memory, and uses it when a task such as a grant report arrives weeks afterward. Claude Academy sums up this approach in the phrase "Tell Claude where things live, once," which comes from its tutorial "Claude for nonprofits in action: getting started."